A security-training company builds practice labs for incident responders, and its lead developer pencils Claude Mythos 5.1 into next quarter's plan. He needs to know how to get it and what to budget.

Claude Mythos 5.2, Claude Mythos 5.1 and Claude Mythos 5 are listed as limited availability. Limited access means that only organizations verified through one of Anthropic's verification programs can use a model. The Cyber Verification Program is one such program. To request access, the company applies to the program that covers its use case.

Budgeting can start before any decision, because each Mythos model has the same rates as the Claude Fable model with the matching version number. Claude Mythos 5.1 and Claude Fable 5.1 both cost $10 for base input and $50 for output per million tokens. The two 5.2 models both cost $8 and $40.